To declare a PHP function that accepts any Claude API message object under API version `2026-10-21`, write a union of the user, assistant and system classes:

```php
function send(UserMessageParam|AssistantMessageParam|SystemMessageParam $message): void {}
```

Return types need the same treatment. The single type used with the earlier PHP SDK now causes a `TypeError` in either position, and an `instanceof` test against it comes out false. That type is `MessageParam`, and in the SDK for `2026-10-21` no object is an instance of it.